Metrics for a case study's results section are meant to come from the user, whom Claude prompts for the data when drafting with Anthropic's marketing plugin. The customer's quote is left as a placeholder. Earlier in the piece sit a result-focused title, an overview of the customer's industry, size and challenge, and sections on the challenge and on the solution that was implemented, with a call to action listed last. This format is defined by draft-content, a skill in the anthropics/knowledge-work-plugins repository on GitHub.